At $10 USD per million output tokens and $2 USD per million input tokens, one of the newest Claude models charges $0.10 USD per million tokens read back from the prompt cache. Writing to that cache depends on the duration chosen: $4 USD per million tokens for an entry lasting 1 hour, or $2.50 USD for one lasting 5 minutes. These are the list prices of Claude Sonnet 5.5, and other Claude models can have different cache-read rates.